**The input changes every week but the report layout never does. How do I write the Claude prompt so I'm not rebuilding it each time?**

Write it as a template with a marked slot for the input. Anthropic's market-intelligence prompt opens with the role and task, puts a `{{DATA}}` placeholder inside `<data>` tags, and then moves on to the sample format:

```text
As a Market Intelligence AI, your task is to analyze data about our competitors. Here is our competitor data:
<data>
{{DATA}}
</data>

Output following this example format:
```

A sample `<competitor>` block for a stand-in company comes next, showing the structure Claude should follow. `{{DATA}}` marks where the material to analyze belongs, so each week's input goes in that spot. The role sentence above it and the example below it can stay as written.